`option.WithJSONSet()` and `SetExtraFields` both add an undocumented field to the JSON body of a Claude API request in the Anthropic Go SDK. They attach in different places. `SetExtraFields` is called on the params struct, while `option.WithJSONSet()` is a request option from the `option` package, passed to the call along with the params. The option looks like this:

```go
option.WithJSONSet("some.json.path", map[string]string{"my": "object"})
```